**Q: Claude Code says `Not logged in`, and our gateway log shows no new entries at all. Is the gateway rejecting the key?**

With nothing new in the LLM gateway's log, the diagnosis is different: no gateway credential is in use. The same conclusion applies when Claude Code shows a login screen other than the company sign-in screen, which is titled **Sign in to your organization's gateway**.

Check that the settings file or variables arrived on the developer's machine. On the **Status** tab of `/status`, a base URL line such as `Anthropic base URL` should show the gateway address, and its absence means the configuration didn't get there. `Not logged in` accompanied by a `401` in the gateway log is a separate case, solved by checking who wrote the `401`.